Connecting Claude to a live RT (Request Tracker) instance is the purpose of one entry in the Claude marketplace. The connection runs over the REST2 API, and the entry takes the form of an MCP server that exposes ticket, queue, user and attachment tools to Claude. The plugin carries the same name as the system it reaches: RT (Request Tracker).